**Depth limit 1 and other limits on a coordinator's agent list**

Multiagent orchestration for a Managed Agents agent on Amazon Bedrock has a depth limit of 1: an agent that a coordinator references cannot have `multiagent` set itself. Archived or nonexistent agents are also not allowed. Duplicates are ruled out in three ways: the agents must be distinct once `self` and string forms are resolved, `self` appears once at most, and names that differ only in letter case count as the same. These constraints apply to `multiagent.coordinator.agents` in the Anthropic Terraform provider's `anthropic_beta_bedrock_agent` resource.